A contractor working on a client's SAPUI5 project has been handed one narrow task: bring the outdated sandbox setup up to date as its own piece of work. The setup in question is the project's FLP Sandbox configuration. UI5 Modernization, a plugin on the claude.com marketplace for modernizing SAPUI5 and OpenUI5 applications, has a dedicated command for it:

```
/modernize-flp-sandbox
```

According to the plugin's listing, this command modernizes FLP Sandbox configurations separately. It is distinct from `/modernize-ui5-app`, the command that launches the full end-to-end workflow across all five phases. Before using the plugin, the contractor confirms its two requirements: the client's code must be a UI5 project with `ui5.yaml`, and the git working directory must be clean.